`claude-opus-4-8` and `claude-opus-4-7` can advise each other with the Claude API's advisor tool (beta). When either is the executor, the model that carries out the task, it may also consult Claude Mythos and Claude Fable 5.2, 5.1 and 5, Claude Opus 5.6, 5.5 and 5, and Claude Sonnet 5.6 and 5.5. Four IDs are not valid advisors for these executors: `claude-opus-4-6`, `claude-sonnet-5`, `claude-sonnet-4-6` and `claude-haiku-5-5`. An invalid pair returns a `400 invalid_request_error`.